**When does a bad mount show up in Claude Managed Agents?**

A developer who mounts a repository or file incorrectly learns about it before paying for any model work. Claude Managed Agents, where Anthropic runs the agent loop, checks what a session (a single agent run) depends on by resolving those resources up front. The step that does this is session creation, `sessions.create()`, so runtime code should expect mount problems there, ahead of any token use.